`client.beta.skills`, the beta namespace for the Skills API in the Claude SDKs, behaves differently depending on the SDK release. Earlier releases attach the `skills-2025-10-02` beta header to its calls even when the caller passes no beta names. As a result, a developer migrating Agent Skills code off that beta can keep `client.beta.skills` only on a release that has stopped sending the header, such as Python SDK 1.2.0 or later, or TypeScript SDK 0.122.0 or later.